An onboarding wiki at a pet-sitting marketplace tells new engineers which Claude API usage level the company is on, using a label nobody can find anymore. One hire worries that the company was downgraded.

The labels changed on June 26, 2026, when Claude API usage tiers, the levels that determine an organization's rate limits, were consolidated into three: Start, Build and Scale. A downgrade in limits was not part of it. Most organizations moved to a higher tier, no organization received lower limits than it had before, and no action was required.

The way to settle the question is to open the Claude Console at platform.claude.com/settings/limits, which shows both the organization's tier and its current limits. The new hire reads the tier name there and replaces the wiki's stale label with a link to that page.